**The catalog and imports in the MCP Inspector**

The catalog is the MCP Inspector's writable list of MCP servers. Servers imported through **Add Servers** are merged into whichever catalog is active. Each server has an id, and an imported server's id may already be taken. In that case the Inspector leaves the decision to the user, who can overwrite, skip or rename.